**Q: If we disable Anthropic Human Review, does Anthropic stop keeping our batch jobs?**

No. Anthropic stores batches sent through the Claude Batch API whether Anthropic Human Review is on or off. That feature is the review, by a small team at Anthropic, of what automated safety monitoring finds, and switching it off does not stop batch storage.

The same holds in workspaces that use Enterprise Frontier Safeguards (EFS), the option that lets you bring your own storage and do your own review. Anthropic still stores batches from those workspaces, and your team can't review batch requests there.